A garden-planning app turns a customer's wishes into planting orders by letting Claude Opus 5.6 call tools. While reviewing his Python streaming loop, the developer meets a response ending with a stop reason he never wrote a branch for, and he wonders whether to carry on and run whatever tool calls it holds.

The value is `"schema_enforcement_failed"`. On the Claude API it signals that the output never matched the schema. The loop should raise an error for such a turn and execute no tools. Placing the test ahead of collecting `tool_use` blocks keeps them untouched:

```python
response = stream.get_final_message()  # from client.messages.stream(...)

if response.stop_reason == "schema_enforcement_failed":
    raise RuntimeError("output never matched the schema")

tool_uses = [b for b in response.content if b.type == "tool_use"]
```

`stop_reason` is the field on the final message that says why the turn ended. Tools run only when it equals `"tool_use"`.